**Q: One of my MCP tool parameters gets copied into an HTTP header, and sometimes its value has accented letters or a leading space. How is that supposed to go over the wire?**

SEP-2243, the Model Context Protocol proposal for HTTP headers on the Streamable HTTP transport (created 2026-02-04, status Final), chose sentinel wrapping. A value that isn't safe as a plain ASCII header value, meaning it has non-ASCII characters, leading or trailing whitespace, or control characters, is Base64-encoded and placed between a fixed prefix and suffix. The header name stays the same:

```http
Mcp-Param-{Name}: =?base64?{value}?=
```

The `=?base64?` prefix and `?=` suffix tell the reader to decode. The SEP records the design as accepted, so check the current MCP specification for authoritative requirements.